Ubersuggest is a plugin in the Claude marketplace, listed at claude.com/marketplace/plugins/ubersuggest-by-neil-patel. Its listing summarizes it as "Keyword research, competitor analysis, backlinks, site audits and AI search visibility — powered by Ubersuggest." The plugin is built for search engine optimization (SEO) research carried out inside Claude, and the listing page has an "Add to Claude" link.